The `initial_events` list of a Claude Managed Agents (beta) deployment supplies the events that kick off each scheduled run, and it can't be empty. One starting event is the minimum, and only two types count as a starting event: `user.message` and `user.define_outcome`. The smallest form with a text message is:

```json
"initial_events": [
  {"type": "user.message", "content": [{"type": "text", "text": "Run the hourly check."}]}
]
```